**Q: A teammate wants to merge three Claude API latency changes untested: caching, a display setting and a tweak to our agent loop. He says they can only help. True?**

No latency lever on the Claude API is free, and each of his three has a known catch. Caching's gain in seconds can be too small to see. A display setting can delay the first text. A change to an agent loop can move seconds in either direction, so it may lengthen the task.

Treat each one as a proposal. A change counts as a win only when the project's eval shows that quality held and a measurement shows that the wait fell on this workload. Keeping the three changes separate also lets you revert each one alone.